Over a long session in Claude Cowork, Gabriel got an interview synthesis exactly right: his agency's categories for grouping feedback and his preferred way of laying out quotes. He has been keeping those instructions in a notes file to paste in again next time.

He can save the finished task as a skill of his own, so that it runs with his standards from then on. First he tells Claude his rules for the task, such as his taxonomy and his quote format, which takes a few minutes of conversation. Then, in the same task, he sends:

```
Make what we've done in this task so far into a skill called /interview-findings.
```

Gabriel reviews the resulting skill and saves it if Claude hasn't already. For the next study he runs `/interview-findings` and leaves the notes file closed.